Marta built a dashboard that shows an agent's checklist while it migrates a codebase. Each time the agent wrote its to-do list, her code discarded the old list and drew the new one. After upgrading, the panel stopped receiving those lists.

Her code listened for `TodoWrite`. In the Claude Agent SDK for TypeScript, that tool was deprecated in version 0.2.136, and version 0.3.142 switched headless and SDK sessions to the Task tools as a breaking change. The four Task tools are `TaskCreate`, `TaskUpdate`, `TaskGet` and `TaskList`.

Renaming the tool in her handler is not enough, because the way of tracking state differs too. Code that consumes these tool calls should accumulate by task ID instead of replacing a snapshot list. Marta therefore keeps a map keyed by task ID and adds or changes entries as Task tool calls arrive.